**Which prompts get tested against each other in the Claude Cookbook's summarization eval?**

Three of them, all defined in `prompts.py`. The evaluation in the Claude Cookbook guide "Summarization with Claude" (August 7, 2024) runs on Promptfoo, an open source LLM evaluation toolkit, and compares `basic_summarize`, `guided_legal_summary` and `summarize_long_document`. The guide's Python analysis lists them in the same order:

```python
prompts = ["basic_summarize", "guided_legal_summary", "summarize_long_document"]
```

Each prompt name also appears in the results columns next to a model label, as in `[3.5 Sonnet] prompts.py:guided_legal_summary_score`, which is how the notebook reports every prompt separately for each model.